For forecasting models, budget pacing models and scenario models built in Google Sheets, Automations.app includes a dedicated skill among the 12 in its Claude marketplace plugin, Google Sheets Skills - Automations.app. The stated aim is that the models it builds are transparent. That skill goes by the identifier `google-sheets-budget-forecasting`.